**I'm tidying up one workspace with the Anthropic Rust SDK. I assumed I'd call `delete` on a service account there and `PATCH` it for edits, but neither seems to exist. What am I missing?**

The names are different from what you expected. For a single service account in a workspace, `client.organization().workspaces().service_accounts()` offers three methods, all aimed at `/v1/organizations/workspaces/{workspace_id}/service_accounts/{service_account_id}`:

- `retrieve(ServiceAccountRetrieveParams)` sends `GET` and returns `ServiceAccountWorkspaceMember`.
- `update(ServiceAccountUpdateParams)` sends `POST`, not `PATCH`, and also returns `ServiceAccountWorkspaceMember`.
- `remove(ServiceAccountRemoveParams)` sends `DELETE` and returns `ServiceAccountRemoveResponse`.

So the Rust method you want is `remove`, even though the HTTP verb is `DELETE`. Each listed type is what you get by awaiting the call, and `remove` is the one whose result type differs from the other two.